**Reference card: the six request fields of an Anthropic federation exchange**

Six fields can appear in the JSON body of `POST /v1/oauth/token`, the Claude Platform endpoint that exchanges an identity provider's token for an Anthropic token under Workload Identity Federation (WIF). The body follows the RFC 7523 `jwt-bearer` grant. Four fields are mandatory, one is conditional and one is optional.

| Field | Status | Value | Anthropic SDK variable |
| --- | --- | --- | --- |
| `grant_type` | Mandatory | Always `urn:ietf:params:oauth:grant-type:jwt-bearer` | None |
| `assertion` | Mandatory | OIDC JWT from your identity provider | `ANTHROPIC_IDENTITY_TOKEN_FILE` or `ANTHROPIC_IDENTITY_TOKEN` |
| `federation_rule_id` | Mandatory | `fdrl_...` | `ANTHROPIC_FEDERATION_RULE_ID` |
| `organization_id` | Mandatory | Organization UUID | `ANTHROPIC_ORGANIZATION_ID` |
| `workspace_id` | Conditional | `wrkspc_...` | `ANTHROPIC_WORKSPACE_ID` |
| `service_account_id` | Optional | `svac_...` | `ANTHROPIC_SERVICE_ACCOUNT_ID` |

**When the workspace is needed.** The field names the workspace that the minted token is scoped to. A federation rule that is enabled for all workspaces, or for more than one, needs it. A rule that is bound to a single workspace does not: leave the field out and the server picks that rule's sole enabled workspace.

**The value to avoid.** Both the field and the variable accept the literal `default`, meaning the organization's Default Workspace. That spelling is deprecated, so write the Default Workspace's own `wrkspc_...` ID.

**Why the service account is optional.** The federation rule has a target service account, and the rule decides which account the token acts as. The field and its variable cannot select a different one. A value that you do send must be the ID of the rule's target account.